`COMPACT_AT_TOKENS` is the threshold that a Python background compaction loop (beta, Claude API) uses to decide when to ask for a summary, and it should be set near the application's real input budget. The loop adds the reply's output tokens to the input tokens, because the next request sends that reply as well.

```python
conversation_tokens = response.usage.input_tokens + response.usage.output_tokens
if (
    conversation_tokens > COMPACT_AT_TOKENS
    and turn < len(QUESTIONS)
    and pending is None
):
    sent = len(history)
```

`pending is None` confirms that no compaction request is outstanding, and `turn < len(QUESTIONS)` confirms that turns remain.